**Channels work but some DMs with Claude redirect to setup**

On Slack Enterprise Grid, Claude Tag can answer normally in the channels of the paired workspace while certain people who message Claude directly receive only a redirect to setup instructions. Connecting their Claude account doesn't change the result. What these users have in common is that they are homed in a Grid workspace outside the pairing, the link between Slack and the Claude organization. One-to-one DMs on a Grid are routed by each user's home workspace rather than by the paired one.